The host of a weekly online trivia night wants teams to answer inside the Zoom meeting while one place keeps the official score. He worries about two screens disagreeing over who is ahead and asks his developer which design settles that.

She chooses the server relay pattern from the Collaborative Apps guide of the Zoom plugin, in Anthropic's knowledge-work-plugins repository. In a server relay, the app's own backend is the source of truth, so the official score lives there. Participants' apps talk to that backend over Socket.io or WebSocket. The guide rates the pattern as medium complexity, between SDK messaging (low) and CRDT sync (high), and says it is best for polls, games and dashboards. A trivia game falls in that group, so the host's budget has to include a backend.